Testing a drone photography booking app, a developer asks about San Francisco's weather and expects a forecast. The printed response ends in a function call instead.

Claude Platform's tool search tool, available on Claude 4.5 and later models, only discovers tools; the application still runs them. Take this Python SDK request:

```python
client = anthropic.Anthropic()

response = client.messages.create(
    model="claude-opus-5-6",
    max_tokens=2048,
    messages=[{"role": "user", "content": "What is the weather in San Francisco?"}],
    tools=[
        {"type": "tool_search_tool_regex_20251119", "name": "tool_search_tool_regex"},
        {
            "name": "get_weather",
            "description": "Get the weather at a specific location",
            "input_schema": {
                "type": "object",
                "properties": {"location": {"type": "string"}},
                "required": ["location"],
            },
            "defer_loading": True,
        },
    ],
)
```

Here `claude-opus-5-6` searches the catalog, discovers the deferred `get_weather` tool and calls it. The response finishes with `stop_reason: "tool_use"`. The app then executes its own weather function and sends the output back as a `tool_result`.